**Who is responsible for old thinking blocks during a fallback?**

*Experienced with the Claude API, new to refusals. Which retry styles need me to touch `thinking` and `redacted_thinking` blocks?*

With server-side or client-side fallback, you do nothing, as earlier blocks are handled for you. The decision only reaches you in a retry that you write yourself, and it turns on the fallback credit token.

If the retry carries a token, resend the blocks exactly as they were; dropping them makes the match fail. Without a token, keeping and removing are both allowed. Prefer keeping them whenever the fallback model can read them. Some models read Claude Haiku 5.5's blocks, for example, so those are worth leaving in for a retry on one of those models.